**Does it matter whether the new result is running or final if the trailing message never mentions that call?**

*Setup: Claude Messages API, async tools. The user asked a side question, Claude's reply got truncated by `max_tokens` mid tool call, and I left it out. Now my data import has something new to report.*

It doesn't matter. When you've left a response out of `messages` and the last `user` message has no block for the import call, you add the new `tool_result` to that message. That holds for a result with `status: "running"` and for a final result. Leave the message's other blocks as they are. The replace and merge rules apply only when the message already holds a result for the same call, since a message can contain one result per call.